**If I stay on my API version, will a deprecated parameter keep working?**

*I've run Claude API integrations for a while. My plan is to hold the API version steady and upgrade only the model. Does that shield me from parameter deprecations?*

Only partly, because a deprecated parameter can break by two routes. A new API version can remove it for every model, and holding your version avoids that route. Separately, a new model can reject the parameter, which can hit you on a model upgrade alone. Both routes apply to `temperature`, `top_p` and `top_k`. Version `2026-10-21` removes them outright. On earlier versions, Claude 4.7 and later models and Claude Mythos Preview return a 400 error when any of the three has a non-default value.